# Design note: Prompt or Tool for a "release summary" feature

**Context.** Our Model Context Protocol (MCP) server follows specification version 2026-07-28. We want to offer a fixed set of instructions that guides a language model through summarizing a release, and people should start it themselves when they want it. The question was whether to expose this as a Prompt or as a Tool, two of the primitives (basic building blocks) that an MCP server can provide.

**What a Prompt is.** MCP defines Prompts as pre-defined templates or instructions that guide language model interactions. They are user-controlled: each is an interactive template, and the user's choice is what invokes it. Slash commands and menu options are the examples that the specification gives.

**What a Tool is.** MCP defines Tools as executable functions that allow models to perform actions or retrieve information. They are model-controlled, being functions exposed to the LLM (large language model) so that it can take actions.

**Decision.** The release summary will be a Prompt, for two reasons. Its content is a set of instructions written in advance, which matches the definition of a Prompt and not that of an executable function. It is also meant to start when a person selects it, in the manner of a slash command or a menu option, and that is user control.

**Where a Tool would fit.** If we later want the model to retrieve information or perform an action through a function, that function belongs in a Tool, since control over Tools rests with the model.